**Shouldn't tool descriptions be as short as possible?**

I keep the `description` field of my Claude API tools to a few words, like "gets weather". I figured it was only a label and the tool's name did the real work.

**Answer:** It is more than a label. The `description` in a tool specification is crucial for helping Claude understand when to use your function. Best practice is to aim for 3-4 sentences, which should cover three things: what the tool does, when Claude should use it, and what kind of data it returns. "Gets weather" touches the first point and skips the other two. Expand it so that it also names the situations that call for the tool and describes the data that comes back.